Work in TDengine IDMP is split by subject across the skills of a Claude marketplace plugin. Import and export tasks go to `idmp-data`, dashboard tasks to `idmp-dashboard`, and attribute definitions and values to `idmp-attribute`. Element annotations belong to `idmp-annotation`, analyses to `idmp-analysis`, and AI availability, chat sessions, and prompt-based creation to `idmp-ai`. All of them come packaged in the IDMP Plugin.